**Preserved-thinking results: response only, on every platform**

The preserved-thinking check, which validates replayed Claude thinking blocks against their conversation history, shows its result only in the response. That holds on every platform, including Amazon Bedrock, Claude Platform on AWS, Google Cloud and Microsoft Foundry. Whether the diagnosis header, which names the first failing block's cause, is forwarded on a 200 depends on the platform. If a platform lacks the controls, the opt-in test does not apply, and a 400 is recovered by strip-and-retry: remove the thinking, retry, and record and persist the strip.